**How do I make Terraform forget an Anthropic resource but leave it alive?**

*Another team is taking over one of our workspaces. I want it out of my Anthropic Terraform provider configuration, but it must not get archived. I'd also like to rename a few resource addresses while I'm there.*

To stop managing the workspace, use a `removed` block that contains `lifecycle { destroy = false }`. Terraform then lets go of the resource without archiving it.

For the renames, use `moved` blocks, which change a resource's address without archiving the object. They can't change a resource's type, so keep them to address changes.

For anything that you keep and that a mistaken plan must never archive, add this to the resource:

```hcl
lifecycle { prevent_destroy = true }
```